Sending several groups of events to one receiver calls for one endpoint with a longer `enabled_events` list. Suppose `https://example.com/anthropic-webhooks` already receives encryption key events through an enabled endpoint, and you want customer-owned storage events there too. Update the existing endpoint, sending both old and new types, because `enabled_events` replaces the whole list. Creating a second enabled endpoint at that address would make the two share a URL, which the Claude API's organization webhooks (beta) refuse with a `409`.